A fitness-coaching app is retiring the sandbox setup its workout-planning agent used last season. The developer wants to stop teammates from starting new runs on it without removing it outright, and has so far relied on a "do not use" note in the team chat.

Claude Managed Agents (beta) has an archive operation for this. An archived environment becomes read-only and accepts no new sessions. The Python SDK offers four management calls:

```python
# Find it among all environments
environments = client.beta.environments.list()

# Look at one by ID
env = client.beta.environments.retrieve(environment.id)

# Read-only, no new sessions
client.beta.environments.archive(environment.id)

# Remove it
client.beta.environments.delete(environment.id)
```

Here `archive` replaces the chat note, and `delete` is the call for a setup the team no longer wants at all. An environment persists until one of those two calls is made.